**Q: We set tool defaults with `default_config` in our Terraform agent toolset. If I set `enabled` on web search itself, that setting wins over the default, correct?**

That's right. In the Anthropic Terraform provider's `anthropic_beta_agent` resource, `tools.agent_toolset_20260401.configs.web_search.enabled` is an optional Boolean that sets whether the web search tool is enabled and available to Claude. It overrides the toolset's `default_config` setting. You can use it to switch web search off or on regardless of what `default_config` says. To make web search unavailable to Claude, place this in the `web_search` block:

```terraform
enabled = false
```